A product manager drafting an evaluation checklist wants observable behaviors to look for during long agent runs, something more specific than "seems smarter."

Yusuke Kaji's team at Rakuten named three behaviors that distinguished Claude Fable 5 from its predecessors, as reported in Anthropic's July 2026 article.

First, it re-checked its own assumptions. When the state of a task changed midway, Fable 5 noticed and corrected a wrong assumption before acting on it, rather than committing to a bad path and discovering it hours later.

Second, it returned to first principles at each step. It re-validated against the original intent without being told, a course-correction that Kaji used to make himself.

Third, it matched the team's taste. Even with minimal guidance, its judgment on ambiguous calls lined up with theirs.

Each one can become a checklist item, labeled as an observation from Rakuten's team.